`anthropic-user-profile-id` ties a Claude API request to an end customer. Its value is the `uprof_` ID of that customer's user profile, and your own customer ID doesn't belong there. Include it on every request made for them, token counting, Message Batches and OpenAI SDK compatibility requests included.

```text
anthropic-user-profile-id: uprof_011CZkZCu8hGbp5mYRQgUmz9
```

Read the ID from your own record of the signed-in end customer. Accepting it from the client would let one customer send requests under another customer's user profile.